**Q: I'm scripting around `ant` list commands. Do I need a pagination loop, and how do I stop `grep` from returning half an object?**

You can skip the loop, because list endpoints in the Claude API's `ant` CLI paginate automatically. The exception is `--format raw`, which prints the response body without auto-paginating.

The broken fragments come from indented JSON, where one item spans many lines. Use `--format jsonl` for scripts. It puts each item on a single line of JSON, so line-based tools such as `head` and `grep` hand back complete items:

```bash
ant models list --format jsonl | head -n 3
ant models list --format jsonl | grep claude-opus-5-6
```

The first command keeps three whole models, and the second keeps the items that contain the search text.